**Our config file has `skill_01AbCdEfGhIjKlMnOpQrStUv` in it and nobody remembers what that is. Quick way to look it up in Python?**

That string is the ID of an Agent Skill, a folder of instructions, scripts and resources that Claude can use through the Claude API. Pass it to `client.skills.retrieve()` in the Python SDK, which fetches the details of one specific Skill:

```python
client = anthropic.Anthropic()

skill = client.skills.retrieve(skill_id="skill_01AbCdEfGhIjKlMnOpQrStUv")

print(f"Skill: {skill.display_name}")
print(f"Latest version: {skill.latest_version_id}")
print(f"Created: {skill.created_at}")
```

The `display_name` gives you a readable label, `latest_version_id` identifies the most recent version, and `created_at` tells you when the Skill was created. Display names don't have to be unique within a workspace, so keep the ID in your config.